The head of brand at a large retailer has a recurring problem. Several groups produce designs, each keeps a slightly different set of components, and people change shared elements on their own. She wants one approved standard and a way to keep it from being altered.

Claude Design has a role for this. In its June 17, 2026 beta update, Anthropic gave larger teams a new admin role with two abilities. The admin can approve a single standard design system, the shared set of components that the team designs with, and the admin can lock down edits.

The first ability answers her problem of competing versions, and the second answers the unplanned changes. The same update made Claude Design keep to a design system across projects.